**`public_url` in the Claude apps gateway AWS Terraform deployment**

`public_url` is the setting in `gateway.yaml` that holds the operator's own internal hostname for Claude apps gateway on AWS. The operator chooses it up front and already holds its ACM (AWS Certificate Manager) certificate. The gateway config is also baked into the container image. For these two reasons, the AWS Terraform deployment in anthropics/claude-code has no first pass with placeholder values, which is a difference from the GCP example. The config is complete before anything is applied.